**What does a candidate have to go through before it counts in a Default Attack Surface Reduction report?**

In the Claude Security plugin's attack-surface-analysis skill, the completion checklist for this stage sets two requirements beyond a recorded trace. Every proven candidate (code shown to be reachable by default but unused by default functionality) must be classified on all four reachability axes: authentication, interaction, configuration gating and protocol session state depth. Every reported candidate and every gate claim must also be confirmed by a clean agent, a separate validator that gets the claim and its coordinates but none of the auditor's reasoning. Items that end up refuted or unresolved are recorded separately and excluded from all counts.